Zoom Contact Center has two kinds of routing profile in its APIs, agent routing profiles and consumer routing profiles. Creating either kind, updating its details or deleting it is covered by the same classic OAuth scope, according to the Zoom plugin for Claude in anthropics/knowledge-work-plugins. Although its description mentions only agents ("Edit agent routing profile"), that scope is `contact_center_routing_profile:write:admin`.